# Troubleshooting plugins and connectors after Claude Desktop v18.35363.2

These entries cover behavior that changed in the release of 2026-12-04. "Third-party deployment" means Claude Desktop deployed with a third-party provider.

**A plugin has no connectors.**
Check whether the file that defines them, such as `.mcp.json`, begins with a byte-order mark, an invisible marker at the start of a text file. Since this release, plugins load no connectors from such a file. Open the plugin's page, which names the file and says how to fix it. Plugins that your organization provisions in a third-party deployment are exempt, so look for another cause there.

**An organization plugin doesn't appear on Linux.**
Linux support for organization plugins arrived in this release, for third-party deployments. Confirm that the computer has the update and that the plugin is in the folder that Claude Desktop installs from:

```
/etc/claude-desktop/org-plugins
```

Read-only folders were addressed in the same release: organization plugins that have them install on macOS and Linux too.

**Sign-in to a managed MCP server stopped working.**
In third-party deployments, compare the sign-in address with the `url` of the `managedMcpServers` entry. The release limited the entry's `headers` and `headersHelper` output to the scheme, host and port of that `url`, so an address that differs in any of the three no longer receives them. Administrators were told to fix this before computers update, by serving the sign-in address at the matching scheme, host and port or by exempting it at the gateway.

**Claude uses a connector's old tool names.**
Send another message. For third-party deployments, the release changed connector calls so that the next message after a rename usually picks up the new names. "Usually" means it isn't guaranteed each time.